Connecting a HubSpot ticket to another CRM record calls for a number that depends on direction. Starting from the ticket, the values are 16 to a contact, 28 to a deal, and 339 to a company (26 when primary). Pointing at the ticket, they are 15 from a contact, 27 from a deal, and 340 from a company (25 when primary). These are HubSpot's built-in association type IDs. Anthropic's `claude-tag-plugins` HubSpot plugin lists them and recommends checking any uncertain one live with `GET /crm/v4/associations/{from}/{to}/labels`.